A dental-supply wholesaler's developer has a script that edits which network addresses may reach Claude, and it decides what went wrong by searching the error text for words like "lock" or "broad". That matching is unnecessary. The Admin API's IP allowlist endpoints (beta, header `anthropic-beta: admin-ip-allowlist-2026-10-22`) return errors in the standard Claude API error format, with a specific code at `error.details.error_code`.

The script can branch on that code and read the related fields beside it in `error.details`. With `ip_allowlist_would_lock_out`, `current_ip` holds the caller's address. With `ip_allowlist_range_too_broad` or `ip_allowlist_duplicate_range`, `ip_range` holds the range in question.

A plain 400 is a different case. It means that the body, a range, a query parameter or the `anthropic-version` header isn't valid. The message names the field, so the script should print the message and the developer should fix that field.